The Modification clause lets the operators of the official MCP Registry change its Terms of Service, in whole or in part. Examples of reasons are changes to the law and changes to the Model Context Protocol (MCP). Notice of a modification is posted on the website that carries the terms or at a successor location. A user who does not agree with the modified terms should discontinue access to and use of the Registry, which is in preview, since continued access or use constitutes acceptance.